**Q: A user pasted a database password into message 4 of a long Claude Haiku 5.5 chat. If I blank it out of that message, am I done?**

Not yet. Claude Haiku 5.5 has preserved thinking, which governs the thinking blocks you send back from earlier turns. When you remove secrets, personal data, or injected text from a history, also remove every thinking block after the first place it appears. Here that means all thinking after message 4. Claude then works without that reasoning.

Editing an earlier message also makes the later blocks fail the prefix check, so a request that kept them can get a 400 error.

A related rule covers incoming content: send a file your user wouldn't expect Claude to trust only in a `tool_result` block.